**What am I giving up by using an agent?**

*My manager thinks an agent on Claude is basically a smarter workflow with no real drawbacks. I'm skeptical but can't articulate why. What are the costs?*

There are several. An agent, where Claude chooses each next step and which tools to use, costs more than the simpler builds. Its mistakes can also compound, with one error building on an earlier one.

Testing gets harder too. The freedom to choose is what makes an agent useful, and that same freedom makes it more difficult to test. Finally, an agent may run for many steps, so you need some trust in the decisions it makes along the way. Those drawbacks are why an agent is reserved for open-ended tasks.